**Decision guide: keep the in-memory `VectorDB` or move to a hosted database?**

The Claude Cookbook's Contextual Retrieval guide (September 2024) includes a Python `VectorDB` class that holds embeddings, the vector forms of text chunks, in memory and persists them with pickle. Whether to keep it depends on the stage of the project.

**Keep it while learning and evaluating.** It was chosen for being easy to read and for requiring no external dependencies, and three features suit experiments:

- *Batch processing.* Chunks go to Voyage AI's `voyage-2` model 128 at a time, while tqdm shows progress.
- *One-time embedding cost.* After the first embedding run, `load_data` saves to `./data/{name}/vector_db.pkl` and reuses that file on later runs.
- *Query caching.* A `query_cache` dictionary remembers the embedding of each query string, so repeated searches during evaluation run faster.

The batching loop at the center of indexing is short:

```python
batch_size = 128
for i in range(0, len(texts), batch_size):
    batch = texts[i : i + batch_size]
    batch_result = self.client.embed(batch, model="voyage-2").embeddings
    result.extend(batch_result)
    pbar.update(len(batch))
```

Persistence is equally compact. `save_db` pickles one dictionary, with the query cache serialized as JSON inside it:

```python
data = {
    "embeddings": self.embeddings,
    "metadata": self.metadata,
    "query_cache": json.dumps(self.query_cache),
}
```

**Consider a hosted vector database for production.** That is the guide's own advice for production use. Starting with `VectorDB` does not lock a project in, because its interface mirrors the patterns found in production solutions, which makes it easy to swap out later.